**Error reference: the Compliance API remote session list**

`GET /v1/compliance/apps/sessions/remote` lists remote sessions for Claude Enterprise organizations. The errors below separate into requests that must be changed and requests that should be sent again.

**400 with `project_ids[]`.** This filter narrows the list to projects in the new projects experience. Check these rules:

* The request covers exactly one organization. A key with access to several must name the project's `organization_uuid` as its only `organization_ids[]` value.
* `user_ids[]` is absent, because it can't accompany the project filter.
* The chosen projects hold up to 5,000 sessions combined. If several projects exceed that total together, request fewer at a time.

**400 with activity ordering.** `order_by=updated_at` sorts sessions by their latest transcript activity. Alongside its `updated_at.*` bound, it allows only `organization_ids[]` as a filter, which rules out `user_ids[]`, `project_ids[]`, and `created_at` ranges. The dependency also runs the other way: `updated_at.gte` or `updated_at.gt` without `order_by=updated_at` is rejected. It follows that one request can't both filter by project and poll by activity.

**429.** Requests ordered by `updated_at` have a rate limit of their own. Both remote session endpoints also count against the shared Compliance API rate limit and a second request budget specific to them.

**503.** Each session in a response carries a `tags` object of user-set labels. If the tags of just one session can't be read, the API fails the whole request. This applies to the list endpoint and to `GET /v1/compliance/apps/sessions/remote/{session_id}/messages`. Retry with backoff.